keeping-your-place is a skill in the Dazzer plugin, a Claude marketplace plugin that provides a memory for a person and their team's AI tools. The skill describes how an agent's working place survives three events: a reset, a compaction or a fresh session. Its description in the listing adds that "Keeping that place is part of what the person installed Dazzer for."